Smartsheet, the work management software company, evaluates AI models individually for each use case. For its customer-facing surfaces the team tested multiple providers and found Claude's output quality strongest for the conversational, action-oriented work that its product required. Claude Sonnet powers both the new AI features within Smartsheet and the Smartsheet MCP Connector, which lets users manage Smartsheet work from a Claude conversation.